A new associate at a buyout fund has been told that the team is moving forward on a deal and needs a list of everything to check about the target before committing. She wonders whether the firm's Claude setup already has a shortcut for this.

Anthropic's GitHub repository anthropics/financial-services, titled Claude for Financial Services, has one. Its private-equity vertical plugin, a bundle of skills, slash commands and data connectors for that line of work, includes a slash command named `dd-checklist`. The command is defined in this file:

```
plugins/vertical-plugins/private-equity/commands/dd-checklist.md
```

The file's header states the purpose directly:

```
description: Generate a due diligence checklist
```

That description matches her task. The repository notes that its outputs are draft analyst work product for review by a qualified professional, so she would still have the checklist reviewed.